Choosing better sites for a clinical trial and getting answers about how a clinical trial platform works are two jobs that Claude can help with when it can reach a customer's Medidata platform data. That access comes from the Medidata connector, a remote connector for Claude. The company behind the platform, Medidata, supplies clinical trial solutions to life sciences organizations, and its customers are the people who can connect their platform data this way.